**Seeing review cases across organizations**

To see the cases that Anthropic has sent about flagged messages, a caller of the Claude platform's beta Compliance API does not need one request per organization. A single list covers each organization within reach of the API key. Recent cases come first unless another order is chosen, and closed cases appear beside open ones unless the caller sets `status`. The endpoint that does this is List Review Cases:

```
GET /v1/compliance/review/cases
```